**Q: Why only three weeks of data in Anthropic's Claude Cowork study? As an analyst, I'd have expected a longer window.**

Anthropic chose three recent complete weeks, May 11–31, 2026, because the category shares shifted around May 11. The company said the shift looked consistent with a change in its own labeling pipeline, the process that assigns each session a category of work, and not with a change in how users behaved. The shares reported in "How people are using Claude Cowork" were computed entirely after that change, and Anthropic said they are correct under either explanation, whether the cause was the pipeline or user behavior.